**JSON Lines as the capture format**

JSON Lines is the format for Claude API request captures used to diagnose preserved thinking, the check that binds `thinking` blocks on models like Claude Haiku 5.5 to the unchanged conversation before them. Two rules define the layout. A `.jsonl` file contains a single conversation, and every line in it is one complete request body. A conversation that made twelve requests therefore becomes a twelve-line file, with a name such as `captures/conversation-0001.jsonl`.